A food-delivery support agent built on the Claude API needs the courier's current position on every turn, as a line such as "Courier is 4 stops away." The developer's code deletes the outdated line from earlier turns and inserts a fresh one, and cache reads suffer.

Claude's prompt cache reuses a request prefix only when it matches exactly, so rewriting old turns invalidates everything after the edit. Two changes fix the agent. First, append the status line to the end of the newest user turn, after the last cache breakpoint (the marker where the cached prefix ends). Second, stop cleaning up history: each earlier turn is resent just as it originally went out, stale status line included. The turn that said "4 stops away" keeps saying so, and the newest turn carries "2 stops away."